Claude Managed Agents splits the work of running an agent between the developer and Anthropic. The developer defines three things: the agent's tasks, its tools and its guardrails. Anthropic then runs the agent on its own infrastructure. During a run, a built-in orchestration harness makes the operational decisions, namely when to call tools, how to manage context and how to recover from errors.